**Everything is greyed out for one person**

A paralegal named Owen messages the firm's IT desk: since yesterday, features he used in Claude are greyed out and some have vanished. The technician finds that Owen's role in the Claude Enterprise organization was switched to "Custom," but he was never added to a group.

That explains the symptom. In Claude Enterprise, custom roles are assigned to groups, and members receive permissions through their group membership. A member set to "Custom" who belongs to no group has no custom role permissions, so every feature that requires permissions is greyed out or hidden. The fix is to put Owen in a group that's assigned to a custom role granting what he needs. The technician should also check the other "Custom" members, since each one should be in at least one such group.